Moving people from doing work directly to reviewing the work that agents do is a paradigm that applies to a lot of AI, in one product manager's opinion. How humans can make that move was, for him, what the question becomes as agents take on tasks. The view belongs to Notion's Eric Liu, who shared it with Anthropic while discussing the agents Notion built on Claude Managed Agents.